The claude.ai Team plan does not include access to the Admin API. This affects usage and cost reporting, because the legacy Usage and Cost API is part of the Admin API. Its usage endpoint, `/v1/organizations/usage_report/messages`, and its cost endpoint, `/v1/organizations/cost_report`, are therefore out of reach for an organization on that plan.